To collect input in a Zoom chatbot card, a developer can use `form_field` for typed text, `dropdown` for a select menu, `date_picker` for a date, and `actions` for buttons. Information is displayed with `header` for a title and subtitle, `message` for plain text, `fields` for key-value pairs and `attachments` for linked images. For layout there is `divider`, a horizontal line, and `section`, a grouping with a colored sidebar. The `build-zoom-team-chat-app` skill of the partner-built Zoom plugin lists these ten as message card components.